Plugin authors who want to see what can be done with the backdrop of the Claude Code desktop window have an example to read, copy and change: Anthropic's Theme examples plugin in `claude-plugins-official`. One conflict needs handling beforehand. If an earlier copy named `desktop-themes` is installed, it asks for the same two command names, so it has to be turned off first. The themes picked in that earlier copy are not carried over.